**How a seller can start building sales tools with Claude Code, following Jared Sires**

Jared Sires joined Anthropic with no coding experience and went on to build tools that its sales team uses. In an Anthropic article dated June 5, 2026, he gave short advice to sellers who wonder whether they could build something similar. It comes down to three steps.

1. **Open Claude Code.** Sires admitted that the word "code" in the name made him "a little bit intimidated just to even start."
2. **Find one task that is slowing you down.** For Sires, the hard problem was an inbox that kept him answering customer emails until 9 or 10 p.m.
3. **Ask Claude how to build a solution for that task.** His inbox tool, a Gmail application called CLAFTS (Claude Drafts), runs on roughly 4,300 lines of code, almost all written by Claude Code.

Sires's own work went beyond these steps in two ways.

He shared what he built. To reach the wider team, he packaged his skills in a Sales plugin for Claude Cowork, which a new hire can install on day one.

He also tied the package to automatic runs. The Sales plugin integrates with Cowork's scheduling feature, so reps can queue skills to run automatically.

Sires explained the payoff for Anthropic's sellers this way: "Our sales people can get back to having meaningful conversations instead of going to update all these different applications." The applications that the plugin connects to include Salesforce, Intercom, Gong and Gmail.